Before signing up, a retired teacher asks the study coordinator what happens to her tissue sample afterwards. Could a company profit from it, and would she hear what researchers find?

Anthropic's clinical-trial-protocol skill (anthropics/life-sciences repository) covers these points in its guidance for protocol Section 10.4. The protocol states that biospecimens, meaning blood, tissue and other samples, may be stored for future research and are coded or deidentified. The types of research are unspecified at this time and may include genetic/genomic research, biomarker discovery or other exploratory work. Specimens may be shared with other researchers, academic or commercial. Commercial use is possible, with no financial benefit to the participant. Future research results are not returned to participants unless they are clinically actionable and the return is approved by the institutional review board (IRB).